Wen is a front-end developer who has assembled instructions and boilerplate HTML/React project files so that Claude can start web apps faster. The files sit in nested subfolders, and he worries that bundling them will flatten the layout or drop something.

With the skill-creator skill from Anthropic's anthropics/financial-services GitHub repository, the bundling is done by `package_skill.py`. The script first validates the skill, which is the folder containing SKILL.md and its resources. If validation passes, it creates a single .skill file that includes all files and maintains the proper directory structure for distribution.

```bash
scripts/package_skill.py <path/to/skill-folder>
```

The file is named after the skill, for example `my-skill.skill`. Wen's templates under `assets/` therefore travel inside the package in their places. The condition matters: a skill that fails validation produces no file.